**Switching between Claude Code's fullscreen and classic renderers**

For a flicker-free display in the terminal, Claude Code offers an alt-screen renderer, turned on with `/tui fullscreen`. Going back to the classic renderer takes `/tui default`; the spelling `/tui classic` is accepted from Claude Code v2.1.327 onward. Setting a renderer relaunches Claude Code into it. If you only want to know which renderer is in use, type `/tui` by itself and it prints the active one.